**Adding context without a model call (TypeScript Agent SDK)**

Sometimes an app has information for Claude, such as the result of a command run outside the session, but doesn't want a reply yet. In the TypeScript Agent SDK, such context can enter the transcript with no assistant turn and no model call. It waits until a later user message triggers a turn and is merged into that message. The switch for this is `shouldQuery: false` on the `SDKUserMessage` you send.

```typescript
const context: SDKUserMessage = {
  type: "user",
  message: { role: "user", content: "Test run finished: 120 passed, 3 failed" },
  parent_tool_use_id: null,
  shouldQuery: false,
};
```